The KoalaFix plugin is listed in the Claude marketplace on claude.com, and its listing shows two included skills, named "koalafix" and "start". The first, "koalafix", is described as the team's shared memory in KoalaFix, a record of facts, decisions, conventions and who is working on what. The second, "start", handles getting connected: it connects KoalaFix and shows what it does in about a minute.